# Worked example: three Windows developers set up Claude Code

Priya, Tom, and Lena all work on Windows machines, and each one gets Claude Code a different way.

Priya wants the terminal CLI through the native install. Her prompt reads `PS C:\`, which identifies PowerShell, so she runs:

```powershell
irm https://claude.ai/install.ps1 | iex
```

Had her prompt shown `C:\` without the `PS`, she would have been in CMD and needed this command instead:

```batch
curl -fsSL https://claude.ai/install.cmd -o install.cmd && install.cmd && del install.cmd
```

Priya works on native Windows and wants Claude Code to use the Bash tool, so she installs Git for Windows, which is recommended for that purpose. Without it, Claude Code would use PowerShell as its shell tool. A developer running Claude Code in WSL can skip Git for Windows.

Tom installs everything through WinGet and treats Claude Code the same way:

```powershell
winget install Anthropic.ClaudeCode
```

His installation will not update on its own. He sets himself a recurring reminder to run `winget upgrade Anthropic.ClaudeCode`, which brings in the latest features and security fixes.

Lena prefers the Claude desktop app, which includes Claude Code. Windows has two downloads, one for x64 and one for ARM64, and she takes the ARM64 build to match her laptop. When a colleague on another system asks, she explains that the app is also available for macOS on Intel and Apple Silicon, and that on Ubuntu or Debian it is in beta and installed with apt.